A code-modernization consultancy has an agent that reads a client's repository, a few uploaded specification files and notes kept from earlier runs. It all works in Anthropic's containers. The lead engineer now wants the commands to run on the consultancy's own machines and estimates the switch as a one-line change.

The one line exists in Claude Managed Agents: an environment created with `config: {type: "self_hosted"}` runs tools in a container the consultancy controls. The estimate is still too low, because resource mounting (`file` and `github_repository` resources) and memory stores behave differently in a self-hosted sandbox than in a cloud environment. Each of the three inputs needs rechecking before the move.

Outputs change too. A self-hosted sandbox has no `/mnt/session/outputs/`, and its worker doesn't upload deliverables. The engineer names an output directory under the working directory in the system prompt, by full path, and collects the files directly.